Under 3,000 words is the limit for the body of a SKILL.md file in a new Claude Cowork plugin, and longer detail belongs in the `references/` directory. The body addresses Claude with directives and is not a message for the user. Its frontmatter needs a third-person description with specific phrases that trigger the skill. The length and `references/` rule is called progressive disclosure, and all of these guidelines come from the Implementation phase of create-cowork-plugin in Anthropic's knowledge-work-plugins repository.